**Q: I'm guessing Claude's role on Respiro ended once the code was written, and the founder handled marketing by himself?**

That guess is mistaken. Anthropic's May 1, 2026 profile of Kostiantyn Vlasenko described the marketing of Respiro, his iOS stress management app, as Claude-assisted too. When Vlasenko needed analytics, Claude went beyond integrating the basic SDK (software development kit) of Amplitude, the analytics service. It set up full user funnels, retention metrics, and tracking of daily and monthly active users. When he needed content, Claude started writing his blog posts and helped him create TikToks.